A consultant briefing a utility's board wants to show what security executives at large technology companies, rather than an AI developer, say about the risks and the opportunity. Anthropic's cybersecurity page carries two such statements under "Insights from defenders."

Anthony Grieco, SVP & Chief Security & Trust Officer at Cisco, spoke to the urgency: "AI capabilities have crossed a threshold that fundamentally changes the urgency required to protect critical infrastructure from cyber threats, and there is no going back."

Igor Tsyganskiy, EVP of Cybersecurity and Microsoft Research at Microsoft, spoke to the opportunity: "As we enter a phase where cybersecurity is no longer bound by purely human capacity, the opportunity to use AI responsibly to improve security and reduce risk at scale is unprecedented." Both are the executives' own views as published by Anthropic.